The page for "Measuring AI Fluency at Your Organization," an Anthropic webinar scheduled for October 13, 2026, names a framework for measuring AI Fluency and describes it as simple. The framework has three parts: mindsets, access, and task success. It appears among the things attendees would learn, in a session billed as covering what an organization should look at beyond usage.